**Worked example: the Brightline Motion memory in Deal Desk**

Deal Desk is a workshop sample for Claude Managed Agents, kept in Anthropic's GitHub repository anthropics/cwc-workshops. In it, a coordinator agent delegates mergers-and-acquisitions (M&A) research to four sub-agents and reads lessons from earlier deals out of a memory store. One of the seed entries for that store is the file `production-ready-agent/seed/memories/brightline.md`. Like every company and financial figure in the workshop, the deal it describes is fictitious.

The entry is headed "Brightline Motion - WALKED (2025)", meaning that the acquirer walked away. The invented deal ran as follows:

1. The target was a robotics integrator with $61M in revenue.
2. A letter of intent (LOI), the preliminary agreement to pursue the purchase, was signed at 10.1x.
3. Integrating the ERP (enterprise resource planning) and MES (manufacturing execution system) software had been scoped at 6 months. Vendor quotes came back at 14-18 months.
4. The synergy case, the expected gain from combining the two businesses, evaporated.
5. The acquirer walked at the confirmatory stage, which follows the LOI, and incurred a $1.8M dead-deal cost, money spent on a transaction that never closed.

The collapse came after the LOI, and the lesson recorded in the memory addresses that timing. It calls integration risk "the silent killer" and gives an instruction for later deals: any target with bespoke internal systems is to receive an integration-complexity score before the LOI is signed. The file writes "BEFORE" in capitals and ends with "Weight this heavily."